Async tools are an optional Claude API feature for slow custom tools, and they narrow the formatting rule for parallel tool use. Ordinarily, all `tool_result` blocks answering one assistant turn travel in a single user message. With async tools, that requirement covers the first `tool_result` block of each call. A call that is still running delivers its later blocks in later messages.